**Why a paused Claude response can come back with no blocks**

An empty list of blocks is an expected result when a Claude request with Resumable Messages (beta) enabled reaches `max_tokens` or the server timeout in the middle of its very first block. Nothing had completed by then, and unfinished blocks are kept out of that list. The field that follows this rule is `content`: at those two kinds of stop it is limited to the blocks that completed.